How small can a cited passage be when Claude points to a source document, and how large? For a document split into sentences, the lower limit is a single sentence, and longer spans such as paragraphs are built by joining consecutive sentences. The step that fixes this lower limit in the Claude API's citations feature is called chunking.